`client.beta.files.upload` and `resources` work as a pair in the Python SDK for Claude Managed Agents (beta). The upload call takes a file opened in binary mode (`"rb"`) through its `file` argument and returns an object with an `id`. The `resources` list, given at session creation, then mounts that file in the session. Both steps are needed to give a session an input file.

```python
with open("data.csv", "rb") as f:
    file = client.beta.files.upload(file=f)

session = client.beta.sessions.create(
    agent=agent.id,
    environment_id=environment.id,
    async_tools={"type": "enabled"},
    resources=[{"type": "file", "file_id": file.id, "mount_path": "/data.csv"}],
)
```